An aquarium-care chatbot passes its list of trusted fishkeeping sites along with every Messages API call that uses the web search server tool. Its developer is rebuilding it on Claude Managed Agents and wonders how much of that code survives.

The names `allowed_domains` and `blocked_domains` carry over unchanged. Their location changes: they are set once on the agent, in the tool's `configs` entry inside `agent_toolset_20260401`, and are no longer sent per request.

```json
{
  "type": "web_search",
  "name": "web_search",
  "enabled": true,
  "allowed_domains": ["fishcare.example.com", "reefguide.example.org"]
}
```

Three differences need checking during the port. Each Managed Agents list holds at most 64 entries. Domains for `web_fetch` cannot include a path. The options `max_uses`, `citations` and `cache_control` do not exist on the Managed Agents `web_search` and `web_fetch` tools, so they are dropped from the configuration.